**A conversation after a rebase**

Sam had rebased a branch in a GitHub repository that uses Code Review, the managed service in which Claude reviews pull requests. He asked Priya why no new review had followed his push.

"Was the rebase clean?" she asked. It was. "Then your pull request still adds and removes the same lines. On github.com, Code Review can keep the earlier result in that case, as long as nobody has resolved an Important finding's thread since that review. Both have to hold. An empty commit or a clean merge of the base branch can lead to the same outcome."

Sam said he hadn't resolved anything, but he wanted a fresh review anyway. Priya gave him two ways: comment `@claude review` on the pull request, or click **Re-run** on the **Claude Code Review** check run.

When the new review finished, Sam opened the **Files changed** tab and noticed a gray annotation on a few lines, with no inline comment there.

"That's a finding tied to a line that wasn't posted as an inline comment," Priya said. "Those show up as annotations on the lines concerned. The color gives the severity. Red is Important, meaning a bug you should fix before merging. Yellow is a nit, a minor issue worth fixing. Gray is pre-existing, so that bug was in the codebase before your pull request."